**Is new reasoning tainted by another model's reply?**

Picture a history in which turn 3 was answered by a non-Claude model and turn 4 by Claude. The reasoning from turn 4 can be sent back on turn 5 and remains valid; the foreign reply sitting before it does no harm. That holds when turn 3 was appended as a plain assistant message containing no `thinking` blocks and the earlier history was not modified. This is how preserved thinking on the Claude API treats blocks minted by Claude Fable 5.1 after such a turn.